**`Agent descriptions are over the 15.0k-token limit`**

This Claude Code warning means that the descriptions of your subagents, added together, exceed an estimated 15,000 tokens. Built-in subagents are left out of the total. Each counted agent contributes its name plus its `description` frontmatter.

```text
Agent descriptions are over the 15.0k-token limit (~16.2k tokens) · ask Claude to trim agent descriptions in .claude/agents/
```

The short form of the same warning reads `agent descriptions are too long`. Going over the limit doesn't remove anything, since Claude Code still loads every agent.